**Replacing a null check on Claude API keys**

A null check was never a precise test: under Claude API version `2023-06-01`, the Admin API reports `workspace_id` as `null` for two kinds of key, those scoped to the default workspace and those scoped to the organization. Version `2026-10-21` removes the field, so logic that assumed null meant the Default Workspace needs a real comparison. Fetch the ID of the workspace named `"Default"` from List Workspaces with `include_default=true`, then match it against each key's `scope.workspace_id`.